# How to clean up SVN working copies with a Claude Code `WorktreeRemove` hook

Suppose your `WorktreeCreate` hook checks out an SVN working copy in place of a git worktree. If you configure nothing else, exiting the session or a call to the `ExitWorktree` tool makes Claude Code remove the path as `git worktree remove --force` would. Git doesn't recognize the SVN directory, so it stays on disk. Pair the creation hook with a `WorktreeRemove` hook, which runs when Claude Code cleans up a hook-created worktree.

**1. Register the hook.**

```json
{
  "hooks": {
    "WorktreeRemove": [
      {
        "hooks": [
          {
            "type": "command",
            "command": "bash \"$HOME/.claude/hooks/remove-svn.sh\""
          }
        ]
      }
    ]
  }
}
```

**2. Read the path.** The JSON on stdin holds the common input fields plus `worktree_path`, the absolute path of the worktree being removed.

**3. Check before deleting.** Claude Code detects changes with git, so uncommitted work in a directory outside a git checkout is invisible to it. Also look for a disk mounted inside the directory, since `rm -rf` deletes the files on that disk too.

```bash
#!/bin/bash
WT=$(jq -r .worktree_path)
if [ -n "$(svn status "$WT")" ]; then
  echo "uncommitted work in $WT" >&2
  exit 1
fi
if mount | grep -qF " on $WT"; then
  echo "disk mounted inside $WT" >&2
  exit 1
fi
rm -rf "$WT"
```

**4. Know what the exit code does.** A non-zero exit with the directory still present fails the removal and keeps the worktree. An exit of 0 brings no git fallback either, so a directory that survives must be deleted by you. Printing `systemMessage` or `continue` has no effect, because Claude Code discards this hook's JSON output fields.